**Spotted `ant auth print-credentials --access-token` inside a shell script at work. What does it do?**

It outputs the access token from a sign-in made with `ant auth login`, where `ant` is the command-line tool for the Claude API. The script most likely captures that output and sends it as a bearer token, which lets a tool such as cURL reach the Claude API without any API key. You need to have signed in first. A full request looks like this:

```bash
curl https://api.anthropic.com/v1/messages \
  -H "content-type: application/json" \
  -H "Authorization: Bearer $(ant auth print-credentials --access-token)" \
  -H "anthropic-version: 2026-10-21" \
  -d '{
    "model": "claude-opus-5-6",
    "max_tokens": 1000,
    "messages": [{"role": "user", "content": "Name three uses for a paperclip."}]
  }'
```